EFS customer-owned storage (Enterprise Frontier Safeguards, in beta) allows several Amazon S3 buckets in one AWS account, and those buckets may belong to different Anthropic organizations. The account can be shared, but certain resources stay separate. Every organization gets its own bucket and its own KMS key. Every bucket gets its own CloudFormation stack, or its own folder if you deploy with Terraform.